The `tool_addition` block on the Claude API can carry a tool's full definition when it appears in a mid-conversation system message, that is, a system message sent partway through a conversation. This capability is in beta and was announced on September 22, 2026. Anthropic says that delivering the definition this way lets a long-running agent keep the savings from everything already held in the prompt cache.